**I'm new to this. A README tells me to run `npx -y` plus a package name and set an API key variable. Where do those pieces go in Claude Code?**

A launch command using `npx`, `uvx`, or a binary means the MCP (Model Context Protocol) server runs on your computer as a local stdio process. Add it like this:

```bash
claude mcp add <name> --env <KEY>=<value> -- npx -y <MCP_SERVER_PACKAGE>
```

Order matters here. The entire launch command sits after the double dash `--`, which makes Claude Code hand flags like `-y` to the server's command and not treat them as its own options. Each environment variable from the README goes in `--env`, placed after the server name and ahead of `--`. A name written directly after `--env` gets read as another `KEY=value` pair and rejected.